Left in position and repeated word for word, an instruction delivered at turn four of a Claude API conversation does no damage to thinking blocks replayed afterward. The same is true of a message scoped to a single turn after it has been cleared. Both conditions, same place and same text, are needed for this to hold. The two cases are the mid-conversation `role: "system"` message and the cleared turn-scoped message, and both pass the preserved-thinking prefix check on those terms.